**How was OffDeal's AI set up before it adopted the Claude Agent SDK, and what went wrong with it?**

Each workstream at the investment bank OffDeal ran on its own dedicated agentic workflow: one built seller lists, another built buyer lists, another created confidential investment memorandums, and so on. The weakness was that every workflow had its solution path fixed ahead of time. CEO Ori Eldarov put it this way in Anthropic's case study: "Each individual API call was smart. But because we had to define the best way to solve a certain problem in advance, if we came across a problem outside the predefined instructions, the models did very poorly." Growth made the brittleness worse, since every time a standard operating procedure changed, the corresponding workflow broke.